Diego maintains a data pipeline with no Claude configuration files yet. He wants a starting file that lets Claude repair Renovate's failing updates and also bounds what each repair costs.

PR Steward, the Claude feature that attempts to fix failing checks on pull requests, takes both settings from `.claude/skills/steward/SKILL.md` on the default branch of a github.com repository. This file covers his case:

```markdown
---
name: steward
description: House rules for PR Steward in this repository
user-invocable: false
disable-model-invocation: true
steward:
  bot_authors: ["bot:renovate"]
  max_usd_per_pr: 10
---
```

The `bot_authors` key lists `renovate[bot]`, written as `bot:` plus the login without `[bot]`. The `max_usd_per_pr` key sets the spending limit for each of the bot's pull requests to $10, though spend can pass the limit before PR Steward stops. The opening `---` must be the first line. Diego still needs **Steward** set to **On** or **On (including drafts)** for the repository.